# Configuration review: a Claude Desktop rollout on Claude Platform on AWS

An administrator proposed these settings for Claude Desktop on 3P, version 20.12914.0, connecting to Claude Platform on AWS.

| Group | Setting | Value |
| - | - | - |
| All | `inferenceProvider` | `anthropicAws` |
| All | `autoModeEnabled` | `false` |
| All | `Bash` in `builtinToolPolicy` | `"ask"` |
| WSL developers | `inferenceCredentialKind` | `vendor-profile` |
| SSH developers, no launcher | `inferenceCredentialKind` | `static` |

**On `autoModeEnabled`.** The proposal assumes that `false` stops the provider from reviewing commands. It doesn't. Since 19.39161.1, a Claude tab session in **Manual** mode asks the inference provider to review Claude's shell commands and the sub-agents Claude starts regardless of this value, and no Claude Desktop setting turns the review off.

**On `"ask"`.** Keep it if users should be prompted when the review returns no verdict. Under the default policy such a command would run, although Claude can refuse it if the request's content, such as excessive length, prevented the review.

**On `vendor-profile`.** This value selects an AWS profile, and Claude Desktop refuses Code sessions in Windows Subsystem for Linux (WSL) with that method. Change this group to an API key (`static`) or a helper script (`helper-script`).

**On `static` over SSH.** With no launcher, Claude Desktop hands the API key to the SSH host, where the same user account or a root user can obtain it. A key printed by a helper script is passed along too, so switch to `helper-script` with a script that prints a short-term key, and limit `sshHostAllowlist` to trusted hosts.